Badge numbers identify staff at a furniture factory outlet, and the developer of its showroom assistant wants the self-hosted Claude Managed Agents server to know callers by them. The number sits in a nested token claim. HR mentions that a departed employee's number is reissued after a year.

`subject_claim` in the `auth.issuers` entry names the claim that identifies the caller. The default is `sub`, and a leading `/` makes the name a JSON Pointer, as in `/staff/badge`.

When it names a claim other than `sub` or `oid`, `stable_subject` applies. With its default of `false`, agent tokens omit the `actor_sub` and `actor_iss` claims. Setting `true` confirms that the provider never changes a person's value of that claim and never gives it to someone else. The server doesn't check this. Reissued badge numbers fail the second condition, so `stable_subject` must stay `false` for this claim.